A platform engineer has the company's Azure-backed coding assistant working on his own laptop and is about to share the configuration with forty developers. One job comes first: anyone deploying Claude Code on Microsoft Foundry to multiple users should pin model versions before rolling out.

Without pinning, aliases such as `sonnet` and `opus` resolve to Claude Code's built-in default for Microsoft Foundry, which can lag the newest release and may not be available in the account. If the resource has no deployment for that default, Claude Code switches to an older model or the request fails. To pin, he sets each model variable to a deployment name. Here the deployments are named after their model IDs:

```bash
export ANTHROPIC_DEFAULT_OPUS_MODEL='claude-opus-4-8'
export ANTHROPIC_DEFAULT_SONNET_MODEL='claude-sonnet-5'
export ANTHROPIC_DEFAULT_HAIKU_MODEL='claude-haiku-4-5'
```

When creating the Azure deployments, he selects a specific model version instead of "auto-update to latest."